**Could someone paste a complete curl command for getting my Managed Agents sessions from Claude Platform on AWS? I'd like to see all the pieces at once.**

This is the full request to the beta List Sessions endpoint on Claude Platform on AWS:

```bash
curl https://aws-external-anthropic.$AWS_REGION.api.aws/v1/sessions \
    -H 'anthropic-version: 2026-10-21' \
    -H 'anthropic-beta: managed-agents-2026-04-01' \
    --aws-sigv4 "aws:amz:$AWS_REGION:aws-external-anthropic" \
    --user "$AWS_ACCESS_KEY_ID:$AWS_SECRET_ACCESS_KEY" \
    -H "x-amz-security-token: $AWS_SESSION_TOKEN" \
    -H "anthropic-workspace-id: $ANTHROPIC_AWS_WORKSPACE_ID"
```

Five shell variables need values before you run it: `AWS_REGION`, `AWS_ACCESS_KEY_ID`, `AWS_SECRET_ACCESS_KEY`, `AWS_SESSION_TOKEN` and `ANTHROPIC_AWS_WORKSPACE_ID`. The `--aws-sigv4` and `--user` options sign the request with AWS SigV4, so the command contains no Anthropic API key. The last two headers carry the AWS session token and the workspace ID.